`ZOOM_APP_CLIENT_ID` and `ZOOM_APP_CLIENT_SECRET` are a Zoom App's credentials, and both values are found in the same place: Zoom Marketplace -> your Zoom App -> App Credentials. This location comes from the Zoom Apps SDK environment variables reference in the partner-built Zoom plugin, part of Anthropic's knowledge-work-plugins repository. The reference adds a warning for the secret, which is used for the OAuth token exchange: "Keep `ZOOM_APP_CLIENT_SECRET` server-side only."